**Sandboxed Python, a persistent shell, or file edits**

Running a Python calculation inside a sandboxed container is a job for the code execution tool, which also handles Bash code. A series of shell commands, where a later one depends on state left by an earlier one, fits the bash tool, because its session keeps that state. Opening a text file, writing a new one or changing an existing one is covered by the Anthropic-defined text editor tool. A developer finds each of these in the Claude Messages API.